**Q: What happens if my Claude Code mod's hook is slow or returns a huge UI tree? I assumed Claude Code waits and renders whatever I hand it.**

It doesn't. Hooks and mods API calls run under time and size limits. Claude Code skips a hook that exceeds a time limit. A tree from a `ui.render` hook isn't drawn if it goes over the nesting, element, `Raster` cell or `Image` byte limit.

As one example of a time limit, a hook's own execution time for one event is capped at 40 seconds on v2.1.339 or later and 10 seconds on earlier versions, with 50 milliseconds for a `prompt.edit` hook. That count excludes time inside `next` or inside a mods API call other than `$.clock.sleep`.